**How a language model reaches live data through MCP**

A language model that needs real-time data, or needs to act in the external world, gets there through the AI application that hosts it. Suppose the model chooses a weather tool in the middle of a chat. The application catches that call, sends it to the server that offers the tool, has it executed, and feeds the result back to the model within the ongoing conversation. This intercept, route, execute and return cycle is how tool execution works in AI applications built on the Model Context Protocol (MCP).